**Who acts on a failed MCP tunnel setup**

Some setup failures for a Claude Enterprise MCP tunnel are solved by waiting, some by restoring a key, and some only through Anthropic.

- Keep the token you have and rerun setup later when the status is 503.
- Get the customer-managed encryption key turned back on when a 400 reports it as disabled or revoked.
- Reach your Anthropic account team when a 400 concerns the organization's configuration.

The account team also handles the 403 that reads `Tunnel management API is not enabled`.